When a list of backup models is assembled from several configuration files, one model can end up in it twice. The Claude API's server-side fallback beta rejects that request: any two `fallbacks` entries that resolve to a single model cause a 400 response, and dropping one of them clears it. The message identifies the later entry by position and name, reading `` `fallbacks[{index}].model` '{entry}' duplicates an earlier entry in the fallback chain.``